The "Standing consent" paragraph closes the `Workflow` tool description in Anthropic's orchestration mode example for the Claude API (Python SDK, `claude-opus-5-6`). `Workflow` is a custom tool that runs subtasks as parallel agents. While a system message confirms the mode is on, the paragraph treats the user's opt-in as already given: workflows become the default for substantive tasks, with a lean toward adversarial verification. It ends when a system message turns the mode off.

```python
"Standing consent: while a system message confirms orchestration mode is on, that "
"opt-in is standing. Author and run a workflow for every substantive task by default, "
"and lean toward verifying findings adversarially. Work solo only on conversational "
"turns or trivial mechanical edits. When a system message says the mode is off, "
"revert to the opt-in rule above."
```